A task that begins in one Microsoft 365 app may continue in another, such as an Outlook thread that leads to a Word document. Claude's actions in the second app are informed by what occurred in the first. The reason is shared conversation state across the Excel, PowerPoint, Word, and Outlook add-ins, a cross-app feature of Claude for M365.